A logistics company runs nightly route-planning jobs on build machines. Its platform engineer wants those jobs to call Claude as a machine identity instead of borrowing a colleague's key, using tokens that the company's identity provider already issues.

Workload Identity Federation on Claude Platform fits this goal, and the Admin API manages the three resources behind it:

- **Service accounts** (`svac_...`) are non-human identities. Service account keys and Workload Identity Federation tokens act as them.
- **Federation issuers** (`fdis_...`) are the OIDC identity providers whose tokens may assert workload identity for the organization.
- **Federation rules** (`fdrl_...`) map an issuer's tokens to service accounts and scopes.

The engineer creates a service account for the route planner, registers the company's OIDC provider as a federation issuer, and adds a federation rule connecting that provider's tokens to the service account. All three sets of endpoints require an `org:admin` access token.